When a trial has several primary endpoints, or analyzes one endpoint more than once, its protocol has two options on Type I error: name the statistical adjustment applied, or explain why none was thought necessary. Writers facing many endpoints may also group those that share the same analytic issues and describe one approach for the group. Both points are in Section 9.4.3, on secondary endpoints, of the FDA clinical protocol template in Anthropic's anthropics/healthcare clinical-trial-protocol skill.